An event-planning product already has a CopilotKit chat panel. Its developer is now hand-writing glue code for an agent backend: a lookup from chat threads to agent runs, plus a relay that currently delivers each reply as one late block of text. The AG-UI adapter for Claude Managed Agents (beta) covers both jobs. It maps each chat thread to a managed session, the running agent instance that holds the transcript and runs tools in a sandbox, and it streams replies token by token. The adapter is used in the CopilotKit quickstart, a runnable personal finance assistant at `managed-agents/copilot-kit-ag-ui` in the `anthropics/claude-quickstarts` GitHub repository. Following it, a thread about a client's conference venue gets its own session, and planners read the reply as it is produced.